**`PreCompact` and `PostCompact`**

`PreCompact` and `PostCompact` are the two Claude Code hook events that bracket context compaction. Compaction summarizes the conversation to free space when Claude's context window fills up, and it can lose important details. `PreCompact` fires before compaction. `PostCompact` fires after compaction completes. Hooks registered under either name run at the matching side of that step.